Freelancers maintain the trail-recommendation bot for an outdoor-gear shop, and one of them asks for browser access to Claude Platform on AWS "just for the bot's workspace." The shop's developer drafts a policy pointing at that workspace's ARN.

The relevant IAM action is `aws-external-anthropic:AssumeConsole`. It authorizes signing in to the Claude Console from the Claude Platform on AWS service page in the AWS Console, through the federation flow. It maps to no route and does not bind to a workspace ARN, so the draft won't work. A granting statement needs `Resource: "*"`:

```json
{
  "Effect": "Allow",
  "Action": "aws-external-anthropic:AssumeConsole",
  "Resource": "*"
}
```

The resulting Claude Console session covers the whole organization, not one workspace. `AssumeConsole` belongs only with principals who may see and act on the whole organization, so the shop has to decide whether the freelancer qualifies.